A long-haul driver follows a handful of companies but rarely has time to check on them. He would like to keep a list of the ones he follows, be told when a price moves, sort his holdings into sets, and look after his regular contributions.

Four kinds of things can be managed through the Scalable Capital plugin for Claude: watchlists, price alerts, portfolio groups and savings plans. These match what he wants, provided he is a Scalable Capital customer and has authorised the connection between his account and Claude. Among the plugin's listed tools are `add_watchlist_item`, `create_price_alert`, `create_portfolio_group` and `get_savings_plan_config`. The plugin's listing states that Scalable Capital does not provide investment advice and that the user bears the risks of investing.